A nudge about time spent with Claude today, or a notice that the current time was set aside, does not come from a plan's usage limits. Such messages reflect boundaries the user picked personally, and they are a different thing from plan usage. The settings behind them are break reminders and quiet hours, optional beta controls available to people on Free, Pro, Max, and Ultra.